Besides the subscription call that takes an event name and a handler, `client.webEventConsumer.event(eventName, handler)`, Zoom's `@zoom/rivet` package offers event shortcuts. Three examples appear in the Rivet Reference Map of the Zoom plugin's rivet-sdk skill, and their names refer to a slash command, a button click and a message posted in a channel:

```text
onSlashCommand
onButtonClick
onChannelMessagePosted
```